An associate on a deal team, Rahul, fields question after question about the same stack of filings. Having an agent re-read every document for each question is costly, and his seniors ask where each figure came from.

The `knowledge-wiki/` quickstart for Claude Managed Agents, in Anthropic's claude-quickstarts repository, distills a document corpus once into a knowledge wiki, which is a versioned memory store. The distillation is one dynamic workflow run made up of extractors, a resolver, analyzers, and an organizer. Repeated analyst questions are then answered from the wiki instead of by re-reading documents, at a lower per-question cost, and every fact carries `[source | as-of]` provenance. Rahul can study the approach on the worked example, a real M&A data room: the 2024 Squarespace / Permira take-private, fetched from public SEC EDGAR filings.